Diego runs IT for a manufacturer that serves software and metadata from internal mirrors wherever it can. He notices that the desktop app asks Anthropic for something related to the list of models that users choose from, and he would like that request to stay in-house.

Claude Desktop on third-party (3P) fetches a signed model catalog, which labels the model picker. Two managed-configuration keys stop the request to Anthropic. Setting `modelCatalogUrl` to a mirror inside the company network fits Diego's habit, because the app then gets the catalog from his own host. Setting `modelCatalogEnabled` to `false` turns the catalog request off instead.

Neither key exists in the Enterprise Admin Console. If the company manages the app through the console, the model catalog can't be turned off there, so Diego should confirm how his devices get their configuration before he builds the mirror.